**Troubleshooting entry: a threaded Python scraper that returns too few results**

This entry follows Session 1 of the Claude Cookbook memory tool tutorial, published May 22, 2025 and run in Python with `claude-sonnet-4-6`. The memory tool (`memory_20250818`) lets Claude store what it learns in files under a `/memories` directory, so that a later conversation can use it. In this session Claude Sonnet 4.6 acted as a code reviewer.

**Symptom.** A multi-threaded web scraper sometimes returned fewer results than expected, and the count changed from run to run.

**Lines flagged.** Claude Sonnet 4.6 marked two calls in `scrape_urls()` as not thread-safe:

```python
if "error" in result:
    self.failed_urls.append(result["url"])  # flagged
else:
    self.results.append(result)  # flagged
```

**Cause given in the review.** Claude's diagnosis was a race condition, meaning that several threads modify shared state without synchronization. The review said that Python's `list.append()` is not atomic in all scenarios. By its account, `append()` calls made at the same time from different threads can interleave their internal list operations, and one thread's append can overwrite another's. The review called this a lost update.

**First remedy offered.** Option 1 of the review was the traditional approach, a thread lock. The lock is created in `__init__` and held around both appends:

```python
import threading

# in __init__
self.lock = threading.Lock()

# in scrape_urls()
for future in as_completed(futures):
    result = future.result()
    with self.lock:
        if "error" in result:
            self.failed_urls.append(result["url"])
        else:
            self.results.append(result)
```

With this change `self.results` and `self.failed_urls` remain ordinary lists on the instance, and the `with self.lock:` block guards each write to them. The lock was not the review's final recommendation, since Claude Sonnet 4.6 preferred an option that avoids shared state.